**Q: New Mac, new to all of this. Claude Code tells me git isn't installed and mentions something called xcode-select. What am I supposed to type?**

The error that Claude Code shows on a Mac without git carries its own instructions: `git is not installed on this Mac. To install it, run xcode-select --install, then try again.`

Run this command in a terminal to install git:

```bash
xcode-select --install
```

When the installation has finished, go back to Claude Code and retry whatever produced the error. Note that `xcode-select` has a hyphen in its name, and `--install` starts with two hyphens.